A recruiting platform has a monitoring panel that counts agent sessions that hit a problem and are trying again. It filters sessions on the `rescheduling` status. After migration to a self-hosted Claude Managed Agents server, the count is always zero.

On a self-hosted server, sessions stay `running` during retries. The `rescheduling` status never appears, so a filter on it returns nothing.

Retries show up in events. The developer watches for `session.error` events whose `retry_status` has the type `retrying`, and counts those. The field's spelling varies by SDK language: it is `retryStatus` in Java and PHP, and `RetryStatus` in C# and Go. A panel written in Go would therefore read `RetryStatus` on each `session.error` event and check for `retrying`.